A cloud session in Claude Code survives a closed laptop, but on a GitHub repository with the Claude GitHub App installed it sees only what was pushed. Consider a developer with three unpushed commits who wants tests written for them. She starts a cloud session from her terminal and shuts the laptop. The session carries on in its cloud VM, yet that VM cloned the GitHub remote, which lacks the three commits. Claude therefore can't write tests for that work. Pushing the commits before running `claude --cloud` would have made them available.